A developer who maintains an older computer use integration on the Claude Platform and wants to move to `computer_toolset_20260801` can follow migration steps that Anthropic publishes with the computer use tool documentation. The starting point of those steps is the tool's previous version, whose identifier is `computer_20251124`. The direction of the move is from that identifier to the toolset.